The Zoom `user` scopes are OAuth permissions for the user resource, and the scopes reference in the Zoom plugin for Claude (anthropics/knowledge-work-plugins) lists three of them:

- `user:read`: view user profile
- `user:write`: update user settings
- `user:master`: full user access

Their admin counterparts, which apply to all users in the account, are `user:read:admin`, `user:write:admin` and `user:master:admin`.